# Triaging an admin's ticket into Claude Tag API work

An organization owner files this ticket, using the wording from Claude Tag settings in claude.ai:

> For #launch-planning: switch on Enable Claude Tag in this channel, revise How Claude participates, change How should Claude work in channels with guests, and paste the attached text into Instructions. Then change our Slack defaults to match.

**Access.** The Claude Tag API is open only to Claude Enterprise organizations. It's a beta feature, and its beta header is `experimental-claude-tag-2026-10-21`. The owner could also change all six settings directly, at **Organization settings > Claude Tag**.

**Direct translations.**

| Ticket wording | API setting | Value type |
| --- | --- | --- |
| Enable Claude Tag in this channel | `enabled` | Boolean |
| How Claude participates | `reply_mode` | Reply mode object |
| How should Claude work in channels with guests | `guest_policy` | Guest policy object |

The reply mode object decides how Claude takes part in the channel, and the guest policy object decides what Claude does while a Slack guest is there. A Java or PHP developer writes `replyMode` and `guestPolicy`, while a C# or Go developer writes `ReplyMode` and `GuestPolicy`. Had the ticket mentioned **Model** or **Environment**, those would map to `model` and `environment_id`.

**One item to clarify.** In claude.ai, **Instructions** labels a Bundle's instructions, which aren't among the six settings. The `instructions` setting is labeled **Channel instructions**. Ask the owner which one they mean before writing the text anywhere.

**One item to send back.** The organization's Slack defaults can't be changed through the API. The owner has to edit them in claude.ai, mostly on the **Slack** page at https://claude.ai/admin-settings/claude-tag/channels/slack.